An aquarium supply store wants to store a customer's tank photo once and then ask Claude about it by identifier. Its developer, working in the Anthropic Python SDK, needs the exact upload call. The Files API method is `client.files.upload`, and its `file` argument is a tuple of three items: filename, binary file object and media type.

```python
client = anthropic.Anthropic()

with open("vision-example.jpg", "rb") as f:
    file_upload = client.files.upload(file=("vision-example.jpg", f, "image/jpeg"))

message = client.messages.create(
    model="claude-opus-5-6",
    max_tokens=1024,
    messages=[{"role": "user", "content": [
        {"type": "image", "source": {"type": "file", "file_id": file_upload.id}},
        {"type": "text", "text": "Describe this image."},
    ]}],
)
print(message.content)
```

The file is opened with `"rb"` so that it is read as binary. The returned object's `.id` attribute supplies the `file_id` value in the image block. File sources are unavailable on Amazon Bedrock and Claude Models on Google Cloud (Google managed), where images must be base64.